Dividing character counts by four is how a homework-help app currently guesses the size of each tutoring exchange, and the developer wants real numbers before deciding on per-student allowances. The app is trialing `claude-haiku-5-5` through the OpenAI Python SDK.

Exact counts come back with the reply. Anthropic's OpenAI SDK compatibility layer, which accepts official OpenAI SDK calls on the Claude API, fully supports `usage.prompt_tokens` for the input, `usage.completion_tokens` for the output and `usage.total_tokens` for the total.

```python
import os
from openai import OpenAI

client = OpenAI(
    api_key=os.environ.get("ANTHROPIC_API_KEY"),
    base_url="https://api.anthropic.com/v1/",
)
response = client.chat.completions.create(
    model="claude-haiku-5-5",
    messages=[{"role": "user", "content": "Explain long division."}],
)
print(response.usage.prompt_tokens)
print(response.usage.completion_tokens)
print(response.usage.total_tokens)
```

Only these three figures are populated; `usage.prompt_tokens_details` and `usage.completion_tokens_details` are always empty. The layer is intended mainly for testing and comparing models, and the native Claude API offers the full feature set.